`anthropic-beta: admin-ip-allowlist-2026-10-22` is the header line that IP allowlist management in the Claude Admin API requires, since the feature is in beta. It belongs on every request, reads and writes alike, and the `anthropic-version` header is required alongside it.

```
anthropic-beta: admin-ip-allowlist-2026-10-22
```

Callers that go through the Anthropic SDK or the `ant` CLI don't have to set the beta header themselves, because those tools send it.